**Prompt migration: additions and cuts**

Prompt migration to current Claude models runs in two directions. On the adding side, describe exactly what the output should contain and request specific features, such as animations or interactive elements, by name. On the cutting side, reduce anti-laziness instructions, the text that urged previous models to be more thorough or to use tools more aggressively. Claude 4.6 models are more proactive and might overtrigger on that older text.